An on-call engineer is scripting against Grafana's alerting and keeps finding three different path prefixes. She can't tell which one serves which purpose, or what belongs in the placeholder in the middle.

The grafana-api skill reference in Anthropic's claude-tag-plugins repository lays out the three families in the Grafana HTTP API:

```
/api/v1/provisioning/                  unified-alerting provisioning
/api/alertmanager/{am_name}/api/v2/    Alertmanager-compatible endpoints
/api/prometheus/{am_name}/api/v1/      Prometheus-compatible reads (rule state)
```

The placeholder `{am_name}` selects the Alertmanager. It is `grafana` for the built-in Alertmanager, or the datasource UID of an external one. To read rule state for the built-in Alertmanager, she therefore uses the prefix `/api/prometheus/grafana/api/v1/`. For an external Alertmanager, she swaps `grafana` for that datasource's UID. The provisioning prefix has no such placeholder.